**When a Managed Agents session ends for good**

A session in Claude Managed Agents can reach a permanent end by completing or by failing, and in both cases it can no longer be used. A single event type covers the two outcomes: `session.status_terminated`. An alerting rule that counts every such event as a failure would therefore also flag sessions that simply completed, since termination is reported for those as well.